**Do I generate `outcome_id` myself, like a client-side UUID?** *I assumed so, and I was about to stick the task text in a `prompt` field too.*

Neither guess matches the event's shape. For Claude Managed Agents (beta), the task in a `user.define_outcome` event goes in `description`, and you send no ID:

```json
{
  "type": "user.define_outcome",
  "description": "Build a DCF model for Costco in .xlsx",
  "rubric": { "type": "file", "file_id": "file_01..." },
  "max_iterations": 5
}
```

The API echoes the event back to you, and that returned copy includes two additional fields, `outcome_id` and `processed_at`. Read the ID from the echo. The `rubric` shown here is required, while `max_iterations` is optional (3 by default, 20 at most).